**I keep a local copy of each Managed Agents session's settings. Can I overwrite it with whatever `session.updated` sends? And is spend in there too?**

Merge it rather than overwrite. Claude Managed Agents emits `session.updated` when a session update changed at least one field, and the event carries only the fields that changed. Replacing your whole copy with it would drop everything else. A removed budget is reported explicitly as `budget: null`, so distinguish a null value from a missing key: an absent `budget` means that field did not change.

For spend, look at `session.usage`. That event is a snapshot of the session's cumulative usage and tracked list cost. Because the figures are cumulative, take the latest snapshot instead of summing successive ones.